A security operations engineer runs all of his team's alerts through one tool and wants to know how he would hear about suspected misuse of Claude, and what the alert would contain.

With Anthropic's Enterprise Frontier Safeguards (EFS), the alert is called a Safety Case. Automated safety monitoring, the layer that looks for patterns of misuse across many requests, creates a Safety Case when it finds a risk, and the customer is the one who reviews it. The engineer has two ways to read these cases: from his company's cloud storage or through an API. They can also be integrated with security information and event management systems. One limit shapes his workflow: Safety Cases do not include inputs and outputs.